A geography quiz app written in Go might give Claude a system prompt that tells it to act as a quizmaster. With the Anthropic Go SDK, that text is written as the `Text` of an `anthropic.TextBlockParam`, placed in a slice, and sent to the Claude API alongside the conversation in `Messages`. The field of `anthropic.MessageNewParams` that receives the slice is `System`.

```go
params := anthropic.MessageNewParams{
	Model:     anthropic.ModelClaudeOpus5_6,
	MaxTokens: 1024,
	System: []anthropic.TextBlockParam{
		{Text: "Act as a geography quizmaster."},
	},
	Messages: []anthropic.MessageParam{
		anthropic.NewUserMessage(anthropic.NewTextBlock("Start the quiz.")),
	},
}
```